One field has to be present on every search result sent to Claude's Managed Agents, although it doesn't make citations appear in `agent.message` events. That field is `citations`. Each `search_result` block, which holds your retrieved text and arrives in a tool result, must include it, and its `enabled` value should be `true`. Reading the requirement as a promise of cited `agent.message` output would be a mistake.